`qty_suspect` is a required number in the NCR contract of Anthropic's claude-for-manufacturing plugin. It records the scope of a nonconformance, not just what was found. A required enum, `scope_basis`, accompanies it and takes one of five values: `single_part`, `lot`, `production_run`, `production_window` or `widened_incomplete_traceability`. The nonconformance report (NCR) must also include the boolean `traceability_complete`.